Three months after rolling out an AI coding tool, Anneke, who runs developer enablement at an insurance company, cannot say how widely it has caught on. Some teams talk about it constantly and others never mention it.

Measuring AI adoption across an organization is one of the topics in the on-demand webinar "How to control costs and show ROI for Claude Code on Google Cloud". The measures it lists include active developers, session counts, and how teams are using skills and plugins. The first measure tells Anneke how many people use Claude Code, and the second tells her how many sessions they run. The third looks at what teams do with skills and plugins. The webinar addresses adoption at the level of the whole organization, which is the view Anneke is missing.